Cowork users got an explanation of what workflows do starting with Claude Desktop v1.15962.0, dated 2026-06-25. The explanation came at the moment it was relevant, before Claude ran a dynamic workflow, and it was displayed a single time. The release notes described this Cowork addition as a one-time prompt.